The type name `org_security_control_attestation_updated` marks an Activity Feed entry about an attestation, which is the value that an organization records for a security control on the Security posture page. In Anthropic's Compliance API, this one type covers four things that a person can do to the attestation: record it, change it, save it again, or clear it. It also covers one event that no person performs, which is the attestation ending automatically.